**What the Zoom Phone API's tags cover**

The Zoom Phone API groups its operations into tags, which the Zoom plugin's Phone reference lists by name. Tags related to call routing include Auto Receptionists, IVR, Call Queues, Call Handling, Routing Rules and Group Call Pickup. Messaging appears as SMS, SMS Campaign, SMS Consent and Fax. Emergency Addresses and Emergency Service Locations concern emergency services, while Phone Devices, Device Line Keys, Firmware Update Rules and Provision Templates concern devices. Recordings, Voicemails, Reports, Dashboard and Zoom Rooms are also tags.